**Recipe: add a custom tool to a new agent and list your agents**

*Goal.* With Anthropic's `ant` CLI, create a Managed Agents agent (beta) that has a documentation search tool of your own, save its ID, and view a compact list of agents.

*Create the agent.* A custom tool gets its own `--tool` flag. The value contains `type: custom`, a `name`, a `description` and an `input_schema` that describes the tool's input.

```sh
AGENT_ID=$(ant beta:agents create \
  --name "Docs Helper" \
  --model '{id: claude-sonnet-5-6}' \
  --tool '{type: custom, name: search_docs, description: Search the docs, input_schema: {type: object, properties: {query: {type: string}}}}' \
  --transform id -r)
```

In this schema the input is an object with one string property, `query`. A second tool would need another `--tool` flag.

The last line handles the output. `--transform` takes a GJSON path, and `id` selects the new agent's ID. Adding `-r` (`--raw-output`) removes the quotes around the string, jq-style, so `$AGENT_ID` holds a clean scalar.

*List the agents.*

```sh
ant beta:agents list --transform '{id,name,model}' --format jsonl
```

The path names fields of an agent directly, because on a list endpoint `--transform` runs once for each item and not on the response envelope. The output contains the `id`, `name` and `model` of each agent.

*Watch the format.* Under `--format raw`, the path applies to the whole page instead of to each item, so it has to be written for the envelope. At a terminal with no `--format`, a list command opens the interactive `explore` view, which ignores `--transform` on lists, so name a format explicitly.